**Onboarding note to a new teammate**

Hi Amara,

Our Claude traffic goes through Claude Models on Google Cloud (Anthropic managed). Anthropic runs the Claude API, and we reach it through our Google Cloud project. Here is what you can build on in your first weeks.

*In your terminal.* Claude Code works with our Google Cloud project through this offering. Its setup steps and feature availability have their own guide, titled Claude Code with Claude Models on Google Cloud (Anthropic managed).

*In application code.* We have the Messages API and the Models API. For your recipe-import task, the input side covers vision (images), PDF support, the Files API and search results. The output side covers citations, message streaming, and structured outputs with typed structured output helpers. Multilingual support is there too, along with custom and pre-built Agent Skills.

*For agents.* Claude Managed Agents is included, sessions and all. You can pick cloud sandboxes or self-hosted sandboxes, and both are beta. Should you lean toward self-hosted, look first at what the "Features not supported" list says about memory stores and workers.

*For administration.* Workspaces, user profiles, reporting and compliance APIs, encryption keys and data handling options are also part of the offering.

One habit will save you time. Finding a feature on the supported list tells you that the offering has it, which is different from knowing that your chosen model supports it. Model support is in the **Availability** section of the feature's own page. If something you need is on neither the supported nor the unsupported list, ask our Anthropic account representative.